**Retry with `bill_to` set to `self` as a fallback?** *Our org carries Anthropic's bill-customers-only restriction. I wanted that retry, plus batches for the leftovers.*

Neither route is open. In the Linked billing beta on the Claude API, most app operators may resend a refused request at their own expense, but that advice doesn't apply to an organization limited to billing customers. A model request that doesn't bill a user profile (your record for a customer) is refused with `linked_billing_required`. Batches are out as well: anything that can't bill a customer, such as Message Batches and Claude Managed Agents, is unavailable to you. Take questions about the limit to Anthropic support, or to your Anthropic account team if you have one.